**Emily Joy on non-developer staff at Prosper Global**

Emily Joy is a director on the corporate partnerships team at Prosper Global, a global humanitarian organization. In the Claude customer story on Prosper Global, she described what Claude changed for colleagues who lack developer skills. Those staff, she said, "are now able to run reports and get those questions answered that they would not have been able to self-serve before."